Yusuf, a general counsel, finds that matters keep getting sent up to him sooner than he would like, and one recent contract review leaned the wrong way. With the ai-governance-legal plugin from Anthropic's claude-for-legal repository, he doesn't need to start over. Its cold-start-interview skill tells users that the practice profile, the file recording the team's positions, improves with use. When a skill's output feels off, that is usually a position to tune, and the output will say which one.

Yusuf can make the change in ordinary words. Saying "update my playbook to prefer X" or "change my escalation threshold to Y" has the relevant skill write the change. The skill sums up the expected arc this way: "Ten minutes of setup gets you a working profile. A month of use gets you one that reads like you wrote it yourself."